The field name `initial_events` appears in two places in Claude Managed Agents, and the two differ over `system.message`. A scheduled deployment accepts that event type in its `initial_events`. A session create call does not; its list is restricted to `user.message` and `user.define_outcome`. Because validation at session creation is all-or-nothing, a stray `system.message` causes the whole request to be rejected.